While checking an extracted table, a clinical trial screener finds a diagnosis date of "2020-06-01". The note itself says only "June 2020". In another row, a drug name appears where the note had it redacted.

Both errors match required-field fabrication, failure mode 2 in the catalog of the clinical-note-extract skill, part of the healthcare plugin in Anthropic's anthropics/healthcare repository. As the catalog describes it, the schema (the list of variables to extract) marks a field required, the note lacks the value, and the extracting model completes it anyway, with a full date or a plausible drug.

The skill's guard is Rule 2, null by default. An absent value comes back as an explicit null with a reason in `null_reason`, never as a guess, so the screener can see that the note did not supply it.